**GitLab and Claude for Work**

GitLab is a medium-sized software company based in North America. Anthropic's Claude Enterprise case study describes it as the leading AI-powered DevSecOps platform, DevSecOps being the combination of software development, security and operations. GitLab adopted Claude for Work, the Claude Enterprise plan, with three aims for its teams: creating high-quality content, gaining deeper insights from data, and accelerating sales cycles.